**A flag that works for a colleague fails on my laptop**

Priya, a backend developer, copies a `claude agents` command from a teammate's notes. It runs on his machine, but on hers it stops with an `unknown option` error, although she has checked the spelling twice.

The likely cause is her Claude Code version. The command `claude agents` opens agent view, the single screen for dispatching and watching background sessions. Agent view is in research preview and has changed quickly, with flags and behaviors added release by release. An older `claude agents` rejects any flag it doesn't yet support, and `unknown option` is the error it gives.

Priya should compare her version with the one that added the flag and run the command on a release that includes it. Other behavior can also differ on an older version, so a key or command may act differently from its current description.